**Q: I updated Claude Code just before Christmas and the model names look different. Did new models ship, and what do they cost?**

Yes. Claude Code 2.1.354, released December 21, 2026, added two models. Claude Opus 5.6 has the ID `claude-opus-5-6`, a 1M context, and a listed price of $4/$20 per Mtok (million tokens). Claude Sonnet 5.6 has the ID `claude-sonnet-5-6`, also a 1M context, and a listed price of $2/$10 per Mtok. They became the default Opus and the default Sonnet on most plans and providers, though not on all of them. One gap at that release was Amazon Bedrock's Mantle endpoint (`bedrock-mantle`), where neither Opus 5.6 nor Sonnet 5.6 was available yet. To see which version you have installed, run:

```bash
claude --version
```